Starting a fresh Cargo project for a plant-nursery inventory bot, a developer plans two things: Claude will call lookups described by Rust structs, and it will return stock entries as Rust structs. Before writing code, they want the dependencies right.

The Anthropic Rust SDK's typed tools (`Tool::for_type`) and structured outputs (`parse()`) examples share one setup command:

```bash
cargo add anthropic schemars serde --features anthropic/schemars,serde/derive
```

It adds three crates and enables two Cargo features. `anthropic/schemars` turns on the SDK's own `schemars` feature, and `serde/derive` turns on serde's `derive` feature. The structs then carry `#[derive(serde::Deserialize, schemars::JsonSchema)]`.

The SDK is async, so the project also needs the Tokio runtime:

```bash
cargo add tokio --features macros,rt-multi-thread
```

Rust 1.94.1 or later is required. The SDK is in beta, and minor releases before version 1.0 can include breaking changes.